The Bubble AI Agent, a Claude-powered assistant in the Bubble no-code editor, works in three steps: it proposes changes, the user approves them, and the edits are applied. It can access broad editor functionality, from the built-in issue checker (similar in spirit to a type-checker on source code) to the full range of Bubble components and workflows. With these it generates complete user interfaces, data schemas and executable logic, all visually editable afterward.